The team behind a board-game rules helper on Claude Mythos 5.2 regularly polishes its system prompt while conversations are open. Their reasoning: a changed prompt just misses the cache once, so nothing can break.

That holds for prompt caching alone, but Claude Mythos 5.2 also has preserved thinking and runs a prefix check on any thinking blocks sent back. A block's prefix is `system`, `tools`, and every earlier message. The check resembles prompt caching, with one difference: a change makes the thinking after it invalid instead of only missing the cache. On Claude Mythos 5.2, a failed check returns a 400 error unless the request chooses a behavior with `prefix_mismatch_behavior`; Message Batches items with it unset get no error, and the API can drop the failing blocks.

Each open conversation should keep the `system` copy that it started with.